**Questions Go developers ask about Claude code execution output and containers**

*My `CodeExecutionToolResultBlock` has nothing useful in stdout. Did the code fail?*

Look at `b.Content.Type`. In the Anthropic Go SDK, `"code_execution_result"` gives you a readable `b.Content.Stdout` along with `b.Content.ReturnCode`. `"encrypted_code_execution_result"` has no readable stdout, although `ReturnCode` and `Stderr` are still there. Any other value is an error, and `b.Content.ErrorCode` identifies it.

*Where are the files Claude wrote?*

They are listed in `b.Content.Content`, one `FileID` per entry. The same loop works for `BashCodeExecutionToolResultBlock` and for `CodeExecutionToolResultBlock`:

```go
for _, output := range b.Content.Content {
    fileIDs = append(fileIDs, output.FileID)
}
```

*Do I need the beta client to set a container?*

No. `Container` on `anthropic.MessageNewParams` has the union type `anthropic.MessageCreateParamsContainerUnion`. Its two variants, `OfContainers` and `OfString`, are both non-beta and go through `client.Messages.New`.

*I use no Agent Skills and want files to carry over to the next request. What do I send?*

Send the previous container's id through `OfString`. That variant is meant for requests without skills, whether you are keeping files across requests or continuing after a `pause_turn`. A request that loads skills puts the id in `OfContainers.ID` instead.

*Does every response include a container id?*

No. When a response has no container, `response.Container.ID` is the empty string `""`. Test it before building the next request:

```go
if id := response.Container.ID; id != "" {
    next.Container = anthropic.MessageCreateParamsContainerUnion{
        OfString: anthropic.String(id),
    }
}
```

Here `next` is the `anthropic.MessageNewParams` value for the follow-up call.